Fatima manages Microsoft 365 for a nonprofit with sixty staff, and her inbox is filling with requests to approve Claude's access to mail. She wants to settle the matter for everyone in one action.

Claude for Outlook needs one-time Microsoft Graph consent for the whole tenant, since Graph is how it reads mail and calendar data. A Global Administrator or a Cloud Application Administrator grants it by opening this link in a browser where they are signed in to the Microsoft 365 tenant:

```
https://login.microsoftonline.com/organizations/v2.0/adminconsent?client_id=c2995f31-11e7-4882-b7a7-ef9def0a0266&scope=https://graph.microsoft.com/Mail.ReadWrite%20https://graph.microsoft.com/Calendars.Read%20https://graph.microsoft.com/User.Read%20offline_access&redirect_uri=https://pivot.claude.ai/auth/callback
```

A Microsoft permissions screen appears, and Fatima, who is a Global Administrator, selects Accept. From then on, all users in her organization can use the add-in without additional Microsoft prompts. This step is separate from deploying the add-in through Integrated apps.